Prefixes tell the identifiers apart in the sample response for creating an RBAC Group with the Claude API. The string `rbac_group_012rppKaSVsmTo6NqRDXQXNF` has the prefix `rbac_group_` and is the group's `id`. The string `rbac_role_016J8xVtKpDq3Wy9ZmN2hR4s` has the prefix `rbac_role_` and is a role ID inside the `role_ids` array. Both come from the example for `POST /v1/organizations/rbac_groups`, a beta endpoint restricted to Claude Enterprise organizations.